**What exactly is Factory, the one listed on the Claude Marketplace?**

Factory is an autonomous software engineering platform powered by Claude, and it has a listing on the Claude Marketplace. Its intended customers are enterprises. The listing says that Factory helps them "continuously build and operate production software through governed autonomous engineering." That description covers two activities, building software and operating it in production, and it frames both as ongoing. The word "governed" fits the controls that Factory offers over the autonomous work, which are approvals, policies and audit trails.